Claude Sonnet 4, whose Claude API model ID is `claude-sonnet-4-20250514`, stopped serving ordinary requests when Anthropic retired it on June 15, 2026. Each Claude API call to it began returning an error, and Claude Sonnet 4.6 was named as the recommended upgrade. Claude Opus 4 was retired the same day. For both models, researchers could ask for ongoing access through the External Researcher Access Program.